`transcripts` and `review` are the two IAM roles whose write conditions may name the encryption key, so a key change has to cover those conditions. When an Amazon S3 bucket for Enterprise Frontier Safeguards (beta) has roles you created yourself, all of them except `media-erasure` must be able to use the new key. The key's own policy also has to let Amazon S3 call `kms:GenerateDataKey`, as the setup file's key policy does, so that S3 Inventory can deliver its daily reports.